Mod drawing in the VS Code chat panel was added for several kinds of Claude Code sessions in version 2.1.304 (October 19, 2026). The addition covered sessions on Amazon Bedrock, Google Vertex AI and Microsoft Foundry. It also covered sessions behind an LLM gateway and sessions with telemetry turned off, letting mods draw in the chat panel in each case.